**My "rescued" metric includes requests that were refused anyway**

*I increment a counter whenever `usage.iterations` has a `fallback_message` entry on Claude Fable 5.2 calls. Some counted responses turned out to be refusals. What's missing?*

A check on `stop_reason`. With the Claude API's beta `fallbacks` parameter, the fallback model can itself refuse, and `"refusal"` on the final response means the whole chain declined. Require both conditions:

```bash
if [ "$(echo "$response" | jq -r '.stop_reason')" != "refusal" ] && \
   echo "$response" | jq -e '[.usage.iterations[]? | select(.type == "fallback_message")] | length > 0' > /dev/null; then
  echo "fallback model served this turn"
fi
```

Keep using `fallback_message` as the served-by signal. It also covers sticky turns, which the fallback model serves without any `fallback` block appearing in `content`.